Commuters text a ferry-schedule assistant to ask which crossing gets them to work on time. It runs on `claude-haiku-5-5`. The developer wants to add a line showing how Claude picked the sailing, but the example at hand names `claude-opus-5-6`, so the plan was to make a second call to an Opus model for the explanation.

No second model is needed. Streaming thinking summaries on the Claude API, a stable feature requested by setting `display` to `"summarized"` in `thinking`, covers more than Opus and Sonnet. The supported Haiku models are `claude-haiku-5-5` and `claude-haiku-4-5-20251001`. From the Fable family, `claude-fable-5-2`, `claude-fable-5-1` and `claude-fable-5` are supported. The Mythos entries are `claude-mythos-5-2`, `claude-mythos-5-1`, `claude-mythos-5` and `claude-mythos-preview`.

The assistant can read the summary from `thinking_delta` events and the sailing time from `text_delta` events in one stream. The thinking block is optional, so the explanation line should be too.